A distributor of standard hardware parts wants to sell to the military's supply system. She can spare only a couple of hours each day and wonders whether steady bidding is realistic on that schedule.

In Anthropic's Small Business plugin, the grant-rfp-writer skill's reference file `opportunity_sources.md` names DLA DIBBS, the Defense Logistics Agency bid board. It characterizes DIBBS as high volume, with short turnarounds and largely commodity items, which matches what the distributor sells.

The file calls DIBBS "the feed behind a workflow of 50 bids a week in under two hours a day." It attaches a condition to that figure: the workflow only works because the filter is brutal and the qualification is fast. By that account, she reaches such a pace by discarding most solicitations immediately and judging the rest quickly, not by reading everything posted.